**Q: I'm new to this. One user's Claude for Office error says `invalid_client` and another's says `Load failed`. The friendly message doesn't help much. What am I looking at?**

Read the `Raw error:` block at the bottom of each paste. The `debug` command in Anthropic's claude-for-msft-365-install plugin treats that block, the underlying SDK or HTTP error, as the ground truth. An `invalid_client` error (a 401 from Google) means the `google_client_secret` is wrong for that `google_client_id`. Verify the pair in GCP Console → Credentials. A `Load failed (<host>)` error is a different problem: the network is blocked at the WebView layer, where the add-in runs. The fix there is for your firewall to allow the host named in the parentheses.